A custom dynamic workflow in Claude Code begins with the user having Claude write one, a JavaScript script that orchestrates many subagents for the user's own task. Once a run does what was wanted, it can be saved as the user's own command. Saved workflows appear in `/` autocomplete alongside bundled ones such as `/deep-research`. The feature is available on all paid plans (turned on in `/config` on Pro), with Anthropic API access, and on Amazon Bedrock, Google Cloud's Agent Platform and Microsoft Foundry.